**What am I on the hook for operationally once I add a file store?**

*Writing the runbook for the Files API on self-hosted Claude Managed Agents.*

Three duties fall to you, because the file store (your bucket or directory) is where each file's contents live:

1. **Backups.** A database backup leaves file contents out, so back up the store separately.
2. **Encryption.** The server doesn't encrypt file contents, so encrypt the store yourself.
3. **Exclusive access.** Let only this one deployment reach the store. A server that runs on a copy of your database, such as a staging server, can delete your files.

The Files API is in preview on self-hosted servers and stays off until you provide the store.